Mei is a graduate student who holds regular video calls with her thesis advisor. She would like to pull the notes from those calls into Claude while she revises chapters, but she has no budget for another subscription and assumes this kind of connection is limited to paying customers.

For Read AI, the AI meeting notetaker listed in the Claude marketplace, the stated condition is an account. Using Read AI in Claude requires a Read AI account, and the integration works with free and paid plans. A free Read AI plan therefore meets the plan condition, so Mei does not have to upgrade her Read AI plan first. Her steps are to have a Read AI account and then choose "Add to Claude" on the listing, which brings her meeting notes, transcripts, summaries and action items into Claude.